**Q: Analytics, spend limits, RBAC: when did the TypeScript SDK get GA methods for them?**

Version 1.4.0 of the Anthropic TypeScript SDK, released on 2026-11-02, added GA (generally available) methods for analytics, spend limits and RBAC (role-based access control). Upgrade to 1.4.0 or later to call those methods.

That release also added two session error types: `tool_use_limit_reached_error` and `compaction_limit_reached_error`. If your code switches on the type of a session error, add cases for both when you upgrade so that they don't fall through unhandled.